The `read:rbac_groups` scope is what an Enterprise Admin API key needs for `GET` requests to the group endpoints of the Claude Admin API, located at `/v1/organizations/rbac_groups`. For `POST` and `DELETE` requests to the group endpoints, the required scope is `write:rbac_groups`. These endpoints exist only for Claude Enterprise (claude.ai) organizations. A key with the read-only `read:org_audit` scope can make the group `GET` requests too.